**What am I allowed to switch off on a Draining bucket?**

*Versioning and lifecycle rules look pointless now that no workspace uses it. EFS, Amazon S3.*

Leave all of it in place. In Enterprise Frontier Safeguards (beta), **Draining** means that no workspace uses the customer-owned bucket now, but one did before. While that status shows, keep the bucket, its versioning, its lifecycle rules, its KMS key and its IAM roles.

Waiting won't clear the status, because **Draining** doesn't end by itself. It ends in one of two ways: you delete the storage destination, or you select the bucket for a workspace again. If you can't delete the destination, talk to your Anthropic account team before you remove Anthropic's access.